**The preserved-thinking beta header and account drops**

The preserved-thinking beta header turns on reporting for Claude Sonnet 5.5 `thinking` blocks that are dropped because an unlinked account replayed them. On the Claude API and Google Cloud Vertex AI, each such drop is reported in this shape:

```
{"type": "thinking_dropped", "reason": "organization_binding_mismatch", "path": ...}
```

Omit the header and the drop is silent. The `prefix_mismatch_behavior` setting, which handles edited histories, changes nothing here, since the cause is routing between accounts.